Cluster preparation for `gateway` mode, in which self-hosted Claude Managed Agents sandboxes on Kubernetes reach the internet through the `cma-egress` proxy, covers three cases. Handle whichever ones describe your cluster before you install:

1. On Azure Kubernetes Service (AKS), meet the AKS requirements for `gateway` mode.
2. If you run node-level DNS, switch it off on sandbox nodes. A sandbox that can reach it fails its startup checks.
3. If network policies of your own allow cluster DNS, exclude sandboxes from them.